`using Anthropic.Models.Files;` imports the Files API types of the Anthropic C# SDK for the Claude API. These are the types that go with `client.Files`, the part of the client that handles Files API calls. One such call is `client.Files.Download(fileId)`, which downloads the output of Agent Skills; the program then calls `ReadAsStream()` on the response.

```csharp
using Anthropic;               // AnthropicClient
using Anthropic.Models.Files;  // Files API types for client.Files
```